# Code review: a group cleanup script for Claude Enterprise

The pull request outlines a script that uses the Admin API to prune groups in a Claude Enterprise (claude.ai) organization:

```text
1. List groups; keep id and name
2. For every group:
     GET /v1/organizations/rbac_groups/{rbac_group_id}/members   (first page only)
3. For each email missing from the identity provider roster:
     DELETE /v1/organizations/rbac_groups/{rbac_group_id}/members/{user_id}
4. Strip excess permissions from custom roles
```

**Step 1: record `role_ids` too.** An audit keeps each group's `id`, `name`, and `role_ids`. Without the role IDs, the script cannot tell which groups carry sensitive roles, and those are the groups whose members need comparing against the identity provider's roster.

**Step 2: page through the results.** Fetching only the first page can miss members.

**Step 3: branch on SCIM groups.** The `DELETE` path is correct, but a group with `source_type: "scim"` was provisioned by the identity provider, which owns its name and its membership. Report those members and make the change in the identity provider. For other groups, a key with `write:rbac_groups` can add or remove members and can create, rename, and delete groups. The group reads need `read:rbac_groups`; a read-only `read:org_audit` key can also call them.

**Step 4: delete it.** Custom roles are managed in claude.ai organization settings, and the API only reads them. The script can still print the catalog for the reviewer, using the Python SDK and a key with `read:members`:

```python
client = anthropic.Anthropic()

roles = client.beta.organization.rbac_roles.list(limit=20)

for role in roles:
    print(f"{role.id}: {role.display_name}")
```

Match `role_ids` against each role's `id`, because Anthropic might change the `display_name` of a role that it provisioned.

**Verdict:** changes requested.